Paying 25 percent above the base input price to store tool definitions is a cost that a high-volume Claude Platform agent recovers early: payback arrives on the second request that hits the cache. The markup applies to cache writes, which place the definitions in the cache for later reuse, and the approach fits definitions that are stable across many requests. The suggested first step for such an agent is to switch this on for tool definitions from the start. The feature is prompt caching.